Does a build that runs R8 or ProGuard need hand-written rules for the Anthropic Java SDK, given that the SDK uses reflection? Normally it should not, because both tools should find the SDK's published keep rules and use them on their own. Manual copying of those rules is the fallback when needed. The rules live in a configuration file that is published with `anthropic-java-core`.